**Zoom Meeting SDK errors about the meeting itself**

Codes 4502, 102006, 102004/103001, 102010/103006 and 102015/103011 concern the meeting, which most of them call a conference. The partner-built Zoom plugin's Windows Meeting SDK troubleshooting guide (v6.7.2.26830) describes them this way:

| Code | Meaning | Solution |
|---|---|---|
| 4502 | Invalid recurring meeting, no meeting occurrence | Verify meeting recurrence |
| 102006 | Conference does not exist | Verify meeting number |
| 102004/103001 | Conference already exists | Use different meeting number |
| 102010/103006 | Attendee limit reached | Contact sales for more attendees |
| 102015/103011 | Conference is locked | Contact host to unlock |